**Federated agent access** in Claude Tag rejects four kinds of host for both gateway addresses and authorization server token endpoints: IP addresses, private-network names, Anthropic-owned hosts, and hosts that cloud providers use for token exchange. The address has to be the public one that the service answers on, such as `https://gateway.example.com` or `https://auth.example.com/oauth2/token`. Skipping the connection check doesn't get around this, because the console can't register a private address in any case.